An administrator picks one bucket for a Claude workspace's encrypted Sealed Safety Data and another for material the review team reads, and the save goes through. The second bucket may still get no Safety Cases and no Transcripts (readable copies of a prompt and response). The fix is to plan on a single bucket and select it under both **Sealed Safety Data storage** and **Safety Case and Transcript storage** whenever a workspace uses the two. The pitfall applies to Enterprise Frontier Safeguards (EFS), in beta.